**I have a chat ID and nothing else. Can I find its owner and model?**

*No list results saved, only `claude_chat_01H5CWunD7RpVJ5bHa8RCkja`.*

Call Get chat messages in the Compliance API (Claude Enterprise) with that ID. Next to `chat_messages`, the response holds the chat's own metadata. Anthropic's example has `id`, `name`, `created_at`, `updated_at`, `deleted_at`, `href` (the chat's claude.ai URL), `model`, `organization_uuid`, `project_id`, a `user` object and a `tags` object. An excerpt:

```json
{
  "model": "claude-opus-5-6",
  "project_id": null,
  "user": {
    "id": "user_01WxYzAbCdEfGhJkMnPqRsTu",
    "email_address": "user@example.com"
  },
  "tags": {"cost_code": "CC-4410"}
}
```

Read `user.id` or `user.email_address` for the person and `model` for the model. The call needs a Compliance Access Key with `read:compliance_user_data`.